**In a Claude Managed Agents outcome, where does the actual instruction go? I see a rubric for grading, but nothing that looks like a prompt.**

The instruction goes in `description`. On the `user.define_outcome` event in Managed Agents (beta), `description` is a string that states the task, and it is what the agent works toward. The `rubric` field separately holds the criteria used to grade the result.

```python
{
    "type": "user.define_outcome",
    "description": "Build a DCF model for Costco in .xlsx",
    "rubric": {"type": "text", "content": RUBRIC_MD},
}
```

Because the task is already there, a separate `user.message` is normally unnecessary. The exception is a general wording like "fixes the reported bug": put a `user.message` with the report first and the outcome second in one `initial_events` array.